**Inference hooks: scope and mechanics**

Inference hooks, which entered beta on August 5, 2026, are a feature for Claude Enterprise organizations. They cover governed prompts in claude.ai, Cowork, and Claude Code. After Claude is pointed at the organization's AI security server, each such prompt is held until the server gives a verdict of allow or deny, and inference proceeds only after that. The requests are signed, and failure handling is configurable. Every denial is written to the compliance Activity Feed.